**`tool_addition` and `tool_removal` cannot be turn-scoped**

`tool_addition` and `tool_removal` blocks carry mid-conversation tool changes (beta) in the Claude Messages API, altering which tools the model can use between turns. They return a 400 error inside a system message with `clear_at: "next_user_message"` (beta header `mid-conversation-system-clear-at-2026-08-21`), whose `content` is limited to a string or `text` blocks:

```text
messages.3: a turn-scoped system message supports text blocks only (clear_at: 'next_user_message')
```

Send these blocks in a separate `role: "system"` message that omits `clear_at`.